**srt rejects my deny pattern with a trailing slash. Why?**

Anthropic Sandbox Runtime (srt) does not allow a deny glob, meaning a wildcard pattern that blocks access, to end in a path separator. The separator becomes part of the compiled pattern, and the resulting pattern can match no path, so the rule would block nothing. Such an entry is rejected at config validation in three places: `denyRead`, `denyWrite`, and a credential file with `mode: "deny"`.

There are two fixes. Drop the separator and write `/data/*`, or add a `**` segment when the pattern should match at any depth.

```json
{
  "filesystem": {
    "denyRead": ["/data/*"]
  }
}
```